The authentication history page in the Claude Console, at `https://platform.claude.com/keys/workload-identity?tab=history`, records Workload Identity Federation (WIF) exchange attempts, and in most cases a denied attempt's entry shows why it was denied. For GitHub Actions, the most frequent cause on GitHub's side is a `sub` claim whose format doesn't match the rule, since its trailing segment changes among `ref:...`, `environment:...` and `pull_request` events. Such an entry carries the reason `match_subject_prefix`.